`thinking.type` set to `enabled` asks for extended thinking, the deprecated fixed-budget mode of the Claude API. A model that has no extended thinking rejects the value with a 400 `invalid_request_error`:

```text
"thinking.type.enabled" is not supported for this model. Use "thinking.type.adaptive" and "output_config.effort" to control thinking behavior.
```

The second sentence names the replacement: adaptive thinking together with effort. Moving requests that set `budget_tokens` over to those two controls is the subject of Anthropic's extended thinking migration guide.